An empty object, `{}`, is the value that follows the Claude Code feature's reference in every `devcontainer.json` example its README gives, as in `"ghcr.io/anthropics/devcontainer-features/claude-code:1": {}`. Anyone looking for settings to place inside those braces finds none documented, because the options table in that same README is empty. The feature in question is `claude-code`, the Dev Container Feature from anthropics/devcontainer-features that installs the Claude Code CLI.